Some events sent to a Claude Managed Agents session never wait in line. The server handles them as they arrive, so their very first echo on the event stream has a timestamp in `processed_at`, the field that marks finished processing. A client watching for a `null` value on these events will not find one. Processing on receipt applies to exactly these three types, in contrast to queued types such as `user.message`:

- `user.define_outcome`
- `user.custom_tool_result`
- `user.tool_result`